Service accounts (`svac_...`) in an Anthropic organization are defined at the organization level, and each one is a member of the organization's default workspace. These named, non-human identities need an extra step to act anywhere else: add the service account as a member of the other workspace. The requirement covers both federated tokens from Workload Identity Federation and service account keys scoped to the organization.